"Yes, those are the cases I care about" and "yes, that's measuring the right thing" are the two responses that show a Claude app's test set and grading are on target. The first concerns the input examples and the second concerns the grades given to outputs. Getting both from the app's owner counts for far more than how the code is packaged, and that is how `/claude-api build-eval` in the `claude-api` skill ranks priorities when building an eval.